**Domain for Anything by WeInc: What the Plugin Does**

Domain for Anything by WeInc is a plugin listed in the Claude marketplace. It takes a domain that the user already owns and points it at something the user already uses, with the request made directly in chat. The result is served over secure https, and the user's part of the setup comes down to one DNS change, meaning one record added to the domain's settings.

The work is divided among three parties. The user states the goal in ordinary words, for example "point acme.com to my Linktree". Claude carries out the setup, which WeInc's listing says takes seconds. WeInc issues the secure https certificate and supplies the one DNS record, and the user adds that record at the place where they bought the domain.

Any https page can serve as the destination. WeInc names a Notion page, a Linktree, a Shopify store, a booking page and a Google Doc as examples, and the list is not limited to these. Four kinds of destination are refused: shortened links, downloads, non-https addresses and fake sign-in pages. A user who has only a shortened link to a page therefore cannot use that link as the target.

A domain often carries email as well as a web address. According to WeInc, email on the domain keeps working after the plugin has pointed the domain somewhere.